**Removing a folder from `org-plugins/`**

`org-plugins/` is the system-wide directory from which Claude Desktop on 3P loads organization plugins, one plugin per subdirectory. Deleting a plugin's folder from it withdraws that plugin. What happens to copies that users already have depends on the app version. Claude Desktop 1.46388.1 or later unregisters each user's copy at the next sync, which occurs at launch or when a session starts. Versions before 1.46388.1 leave the copy installed.